**"Current result" from the `wolfram_alpha` tool**

"Current result" was the label under which the `wolfram_alpha` tool returned the Earth–Mars distance in the Claude Cookbook recipe of April 3, 2024. This custom tool queries the Wolfram Alpha LLM API from Python `anthropic` SDK code configured with `claude-haiku-5-5`. In that run the value was 2.078 au (astronomical units), accompanied by unit conversions and a light travel time of 17 minutes in vacuum. Claude presented it as the current distance, giving 2.078 au, 3.109×10^8 km and 193.2 million miles.